**Troubleshooting: the security-guidance plugin said nothing after a commit**

*Symptom.* The security-guidance plugin is active in Claude Code, a commit went through, and no security finding appeared.

*Background.* When Claude runs `git commit` or `git push` with its Bash tool, the plugin starts a deeper agentic review of the change in the background. Silence afterward has several ordinary explanations.

1. **You made the commit yourself.** Only commits and pushes that Claude issues through its Bash tool trigger this layer. A commit from your own shell is not reviewed, and neither is one run through the `!` shell escape inside the session. Ask Claude to commit if you want the review.

2. **The hourly cap was reached.** Commit and push reviews stop at 20 per rolling hour.

3. **The findings were repeats.** The plugin also reviews the diff at the end of each turn. If the commit review finds only what that earlier review already reported, Claude is not re-prompted. A clean commit therefore produces no visible output from this layer.

4. **The risky-looking code was judged safe.** Before reporting, the commit review reads callers, sanitizers and related files to decide whether a finding is real. That keeps false positives low for patterns that look dangerous alone but are safe in your codebase.

5. **A prerequisite is missing.** The agentic review needs Python 3.10 or later and a successful install of the Claude Agent SDK. Without them, first-party authentication falls back to a single-shot review, and on third-party providers such as Amazon Bedrock or Google Cloud's Agent Platform the model-backed reviews skip.

*If you expected the commit to be stopped.* No layer of the plugin blocks writes or commits. Findings reach Claude as instructions to address in the conversation, and the review model can miss issues, so treat the plugin as one layer of defense in depth.